**Finding why a turn ended and handling task events (Python Agent SDK 0.1.46)**

The reason a conversation turn ended became inspectable in version 0.1.46 of the Claude Agent SDK for Python, through a new `ResultMessage` field called `stop_reason`. Type-safe handling of task-related events was another addition of that release, delivered as three message subclasses whose names are `TaskStarted`, `TaskProgress` and `TaskNotification`.